**Worked example: from rough notes to a shared lesson plan with MindMeister**

Suppose a teacher has a page of rough notes for a class and wants a lesson plan in visual form. The teacher uses Claude with the MindMeister MCP server, which connects a MindMeister mind map workspace to an AI assistant, and has already authorized the assistant.

The teacher begins by pasting the notes as an outline. Converting notes and documents into maps is one of the things an authorized assistant can do, and uploading a file would serve the same purpose. With nothing written yet, the teacher could have given only a topic or an unstructured brain dump, since the assistant can also build a structured visual map from a prompt.

Next, the teacher asks for the material to be laid out as a lesson plan. Lesson plans are among the planning frameworks that the server lets an assistant run visually, along with SWOT, OKRs, meeting agendas and concept maps.

Finally, the map has to reach other people, and there are two routes. The assistant can share it as a view-only link, or export it as a PDF, PNG, DOCX or TXT file. The teacher picks a view-only link for a colleague and a PDF to hand out. For share links the server provides `mm_share_links_create` and `mm_share_links_delete`, and it also has `mm_collaborators_list` for listing collaborators.